**Design note: process failures and memory pressure in Claude Code background sessions**

Claude Code's agent view (`claude agents`, research preview) relies on a supervisor process, which runs each background session's terminal in its own host process. If a host process dies or stops responding, Claude Code shows the reason and offers a restart. The conversation is saved in both cases, and the restart resumes it.

Rows running a shell command are handled differently. Restarting one would run the command again, so Claude Code never restarts it, whether you press `Enter` on the row or use `claude attach`. The row's message and `claude attach` both state that the command isn't run again.

A session's process can also exit before it finishes starting. The row's status then names the exit and may add `possibly low memory — free some up and retry`. The wording is tentative because the note is a hypothesis and not a confirmed cause. Claude Code adds it only when all of these hold:

- The process exited without writing an error.
- No signal stopped it.
- The host reported low memory at that moment.

A process that wrote an error before exiting gets that error on its row instead.

Recovery starts with freeing memory on the host. Press `Enter` on the row afterwards, and once more if the footer asks, and the supervisor starts a new process for the session.

The supervisor also acts without being asked. While memory stays low, it stops idle sessions to free resources. Idle pinned sessions come second: it stops them too if stopping the other idle sessions freed nothing.